Message threads, announced by Anthropic on November 2, 2026, are in public beta on four platforms: the Claude API, Claude Platform on AWS, Claude Models on Google Cloud (Anthropic managed), and Claude in Microsoft Foundry. The feature starts a thread with a first request that contains the full conversation, and it lets each following request send only the new messages and the ID of the previous response.